An engineer on a fitness-coaching app has just finished first-time setup of signed agent tokens. He edited `docker-compose.yml` so the server gets its key directory and added the new section to the settings file. His habit is to restart the containers after any edit.

A restart is the wrong step here. After setting up agent identity, the feature in which a self-hosted Claude Managed Agents server signs tokens naming each agent, the Compose stack is brought up with this command, run from the Compose file's directory:

```bash
docker compose up -d
```

Two cases use a different route. On Kubernetes, follow the regular procedure for applying a change to the settings file. Use that same procedure when only the settings or the key files changed, as when he later adds another audience and leaves the Compose file alone.